**Design system plugin not showing up. Where do I look?**

*Claude Desktop on third-party (3P). Published our brand as a plugin, listed it, nothing appears.*

Open `main.log` in the app's logs folder and search for the plugin's name. A design system (brand and style templates for Design and Slides) that fails to appear may be logged with one of three words, and each has its own fix:

- `unpinned`: set `ref` to the full commit for a Git marketplace, or set `manifestSha256` for a web server.
- `external`: move the plugin into the marketplace's own repository.
- `unverified`: add the `sha256` of the plugin's archive in marketplace.json.

When the log has no line for the plugin, check the `plugin@marketplace` spelling, whether the computer can fetch the repository, and whether Artifacts and Design, Slides, or both are on.